A data team's agent starts long spreadsheet exports through a custom tool. An analyst interrupted the agent halfway through one, yet the export job ran to the end, and the agent never used the result that the client sent.

Both effects are expected in a Claude Managed Agents session (beta, header `managed-agents-2026-04-01`) with async tools, which let the agent keep working while tool calls run. The server can close a call while client code is running it, such as at an interrupt. After that, the server ignores the client's result. Closing the call doesn't stop the client's code, and a self-hosted worker can also still run the call.

The client should keep reading the event stream and watch for the server's error result. The server writes a `user.custom_tool_result` event when it closes a call, so the client matches it to the export by ID.